A podcast network's developer reads about splitting Claude spend by claude.ai project and wants the same view for the transcript-summarizing service that the network runs from a Claude Console organization. That view isn't available there. Usage and Cost Analytics API reports by claude.ai project and project tag (a label that an organization puts on a project) are only for Claude Enterprise organizations. They are in beta, with the beta header `analytics-usage-cost-2026-08-24`.

The developer still has a way to divide the bill. In a Claude Console organization, the Usage and Cost Analytics API breaks down cost by workspace, so workspace is the unit to report on for the summarizing service. If the network's producers also work in a Claude Enterprise organization, the project and tag reports apply to that organization.